Finding out which Zoom user endpoints exist and learning how to orchestrate calls are two jobs, and the partner-built Zoom plugin in anthropics/knowledge-work-plugins assigns them to different places. Orchestration patterns belong to the `../examples/` folder, which the plugin says should not be treated as canonical for path names. Discovery and inventory belong to a file whose methods and paths were generated from the official Zoom API Hub `paths` object. That file is `users.md`, the plugin's Zoom Users API reference.